**Worked example: a plan for a claims status panel**

An insurer wants a customer portal panel that shows the status of a claim. The panel calls the portal's backend, `claims-api`, which reads from `claims-core`, an older internal system. Following Claude Academy's AI-native SDLC playbook, the engineer starts Claude Code in plan mode, where Claude reads code without editing it. The engineer supplies `intent.md` and `spec.md` and asks for a plan covering the changed files, the work order, and the tests that prove the change. The approved result is `plan.md`:

```markdown
# Plan: claims status self-service (from intent.md and spec.md)

## Files that change

portal/src/claims/StatusPanel.tsx (new), claims-api/routes/status.py, claims-api/tests/test_status.py

## Order of work

1. Add the status endpoint behind existing auth (R1, R2, R3).
2. Panel against the endpoint, with the 60-second cache (R1, R4).
3. Wire into the portal nav.

## Risks

The claims-core API rate-limits at 50 rps; the panel must cache (spec concern 3).

## Proof

test_status.py covers the four claim states (R2) and fails on any extra field (R3); screenshot matches the approved mock.
```

R1 to R4 are the numbered requirements in `spec.md`, and concern 3 is a risk that the spec flagged. These citations let a reviewer compare plan and spec line by line.

Before approving such a plan, the engineer asks Claude what the change could break, which step is most risky, and what alternatives it passed over. The plan is ready when an engineer outside the conversation could build the panel from it alone. A plan of that quality often lets Claude implement the change in one pass.